Having `claude-opus-5-6` work out a mean and standard deviation by running code needs only an ordinary Messages API call from the Anthropic Python SDK plus one item in `tools`:

```python
import anthropic

client = anthropic.Anthropic()

code_tool = {"type": "code_execution_20250825", "name": "code_execution"}
question = "Use the code execution tool to calculate the mean and standard deviation of [1, 2, 3, 4, 5, 6, 7, 8, 9, 10]"

response = client.messages.create(
    model="claude-opus-5-6",
    max_tokens=4096,
    tools=[code_tool],
    messages=[{"role": "user", "content": question}],
)
print(response.to_json())
```

The dictionary stored in `code_tool` turns on the code execution tool. Its `type` selects the version, `code_execution_20250825`, and its `name` is `code_execution`.